Adaeze maintains a research assistant for a biology lab. She already gets alerts from the lab's server when its tools change, and she assumes everything else the server exposes needs a separate home-made syncing scheme.

Before building one, she should know that the Model Context Protocol (MCP) notification pattern is not limited to tools. It extends to other MCP primitives, enabling comprehensive real-time synchronization between clients and servers. In protocol version 2026-07-28, a client opens a stream with `subscriptions/listen`, and the `notifications` filter names the event types it wants; `"toolsListChanged": true` is the entry for tool list changes. The server answers with `notifications/subscriptions/acknowledged`, whose `notifications` field shows the subset it agreed to honor, omitting unsupported types. Adaeze checks that acknowledgment to see what her server will report, and keeps polling because delivery is best effort.